Two servers, one suspected intruder, and a developer at a wedding-photo gallery service who wants a record of events before anything is torn down.

Both servers run an install of the company's Claude Enterprise MCP tunnel, and saving logs is the engineer's first task in the compromise response. The time limit is 1 minute. The first capture goes to `~/tunnel-logs.txt`, and each further install or project gets another file name, so the second server's logs land in a file of their own.

These files can hold sensitive data, and each one is copied to a safe system. The copy must not hold up the next step, which is stopping the stack as soon as the Owner has archived the tunnel. If the files aren't copied by then, the developer stops the stack and copies them afterward.